**Q: My coding assistant sometimes invents API methods that don't exist or hands me patterns that were deprecated a while ago. Is that the kind of thing Context7 is meant for?**

Yes, that is the problem it targets, according to its listing in the Claude marketplace. The listing for Context7, Upstash's documentation lookup MCP server, describes a common LLM weakness: a model's training data goes out of date, and the result is hallucinated APIs (interfaces the model makes up) and deprecated code patterns. Context7's answer, as the listing presents it, is to stop depending on that stale information and to pull current documentation straight from source repositories instead. Up-to-date, version-specific documentation and code examples are delivered into your prompt, so the model has present-day reference material to work from.